Connecting the frontend to the live API happens late in a build by the Long-Horizon Coding Agent Demo, after the full Lambda handlers are implemented, and it is done by wiring in `VITE_API_URL`. UI polish, test writing and the final commit follow as the last step. The agent build order in `prompts/BUILD_PLAN_TEMPLATE.md` of anthropics/riv2025-long-horizon-coding-agent-demo, archived after being built for the AWS re:Invent 2025 demo, numbers the connection step Phase 3 and the closing step Phase 4.